**It's my first day with the Claude for Government Analytics API and I keep getting 400s with different messages. What do the common setup ones mean?**

Each one points to a specific fix:

- `The analytics API is not enabled for this organization.` The API is off by default. Turn on **Analytics API** under **Settings > Config** in the organization admin portal. If it's marked **Locked by your tenant**, only a tenant administrator can change it.
- `beta_header_required`: send `anthropic-beta: analytics-usage-cost-2026-08-24`, needed while the API is in beta.
- `Extra inputs are not permitted`: check the parameter's name, including its `[]`, as in `group_by[]`.
- `must be an RFC 3339 timestamp with a UTC offset`: use the form `2026-10-01T00:00:00Z`. If you build the URL yourself, write a `+` in an offset as `%2B`.